**Q: I listed another plugin as a dependency by name only. I assumed Claude Code would pin it to whatever version I had when I published. Is that right?**

No, nothing gets pinned. A Claude Code plugin that declares a dependency without a version constraint accepts any new release of that dependency.

The risk is concrete. Suppose your plugin calls an MCP tool that the dependency provides, and the dependency's maintainer ships a release that renames that tool. Your plugin then breaks for everyone who updates, even though you changed nothing. If you want to limit which releases your users receive, declare a version constraint, a semantic-version range you have tested against, such as `~2.1.0`, on that dependency.